**Q: Which method on the Anthropic Python client handles vision? I keep looking for a separate image call.**

You don't need a separate one. Claude's vision capability in the Claude API uses the regular `client.messages.create` call that also serves text requests. What changes is the user message: `content` becomes a list, and the picture is a content block with `"type": "image"` and a `source` object that supplies the image.

```python
import anthropic

client = anthropic.Anthropic()
response = client.messages.create(
    model="claude-opus-5-6",
    max_tokens=16000,
    messages=[{
        "role": "user",
        "content": [
            {"type": "image",
             "source": {"type": "url", "url": "https://example.com/image.png"}},
            {"type": "text", "text": "Describe this image"},
        ],
    }],
)
```

The `source` object can also carry inline data, using `"type": "base64"` with `media_type` and `data`.